An async call on the Messages API is a tool call whose first result, the `tool_result` block in the `user` message right after the call, is a running result, meaning that it has `status: "running"`. The call is running until its final result is in `messages`. A final result is any `tool_result` block other than a running one. The API reads this state only from the conversation. Async calls are part of async tools, which work with custom tools on Claude Opus 4.8 and newer models.